**I assumed a Claude Desktop bootstrap server always forces a browser login. We'd rather authenticate the machine. Possible?**

A browser login isn't mandatory. In request-headers mode, your bootstrap server (the endpoint that returns Claude Desktop's configuration) authenticates the device or a service account instead of the person. The credential can be a static `Authorization: Basic …` header, an API-key header, or a short-lived token that a script on the device fetches from your secrets manager.

Set `bootstrapUrl` together with `bootstrapHeaders`, `bootstrapHeadersHelper`, or both. There is no browser step and no per-user sign-in. The trade-off is that the response cannot differ by signed-in user unless the headers you send identify one, so plan for that if you want per-user profiles.